**I'd budgeted a sprint to build an MCP client so that Claude can reach our vendor's hosted MCP server. Is that work necessary?**

You can skip building the client. The MCP connector on Claude Platform connects Claude to remote MCP servers so that Claude can call the tools that those servers offer, and you don't run your own MCP client to make that happen.

Your vendor's hosted server is the kind of target that the feature is for, since it is a remote MCP server. Compare this with custom tools, where Claude asks for a call and your code runs the tool and returns the result. The MCP connector fits when the tools already live on a remote MCP server and you want Claude to call them.